**Walkthrough: how Shopify's Sidekick handles an analytics question**

Sidekick is Shopify's AI-enabled commerce assistant. At the time of Anthropic's customer case study on Shopify, it used Claude Sonnet 4.5 to orchestrate complex reasoning chains of the kind that would typically call for technical expertise. The steps below follow one analytics request, using the description given by Andrew McNamara, Shopify's Vice-President & Head of Machine Learning.

1. **The merchant asks.** The question arrives in natural language, with no query code written by the merchant.
2. **Sidekick looks things up.** McNamara said it "can combine other aspects of Shopify," and his first example was looking up certain products.
3. **Sidekick writes a query.** It translates the request into ShopifyQL, Shopify's query language. These analytics queries can be complex and can combine multiple data sources.
4. **Sidekick refines.** It can use the information gathered so far "to write an even better or more contextual analytics query," in McNamara's words.

The case study calls this cycle an agentic loop, one that keeps pulling in relevant context to shape the response.

When the question requires multiple pieces of information, Sidekick orchestrates both parallel and sequential tool calls to gather them. Anthropic's account says each call gains from Google Cloud's reduced latency, and that savings of a hundred milliseconds per tool call compound into conversations that flow naturally.

Analytics is one of several jobs that Sidekick does. The same assistant also guides new merchants from store setup through SEO optimization to their first sale.